`agent.updated` and `environment.updated` do not fire on every update in Claude Managed Agents webhooks (beta). `agent.updated` requires that a new version of the agent be published, and `environment.updated` requires at least one changed field. Similarly, `environment.archived` is not emitted when an already-archived environment is archived again, and an environment's work items emit no webhook events. `environment.deleted`, by contrast, fires even when the deleted environment had been archived first.